**Our dashboard counts fewer memory stores than we've created. Is `list` dropping some?**

If any were archived, yes, and that's the default. Listing Claude Managed Agents memory stores (beta) returns the stores in the workspace and excludes archived ones until you ask for them. The flag is `include_archived`, set to `true`. Java and PHP spell it `includeArchived`, while C# and Go use `IncludeArchived`. In Python:

```python
for memory_store in client.beta.memory_stores.list(include_archived=True):
    print(memory_store.id, memory_store.name, memory_store.archived_at)
```

Each store in the result exposes `id`, `name` and `archived_at`, so the dashboard can display the archive information beside the name. An archived store is one that has been made read-only and can no longer be attached to new sessions.